**The PDF shows its marking, the Word copy doesn't**

While testing a file inventory for an architecture studio, a developer attaches a Word proposal and a PDF export of it to a claude.ai chat. Both carry a Microsoft classification. The inventory picks up the PDF's marking and finds nothing for the Word file. Code execution is off in that chat.

This gap is expected. The Compliance API returns Microsoft Purview sensitivity labels in beta for Claude Enterprise organizations, but some content that reaches Claude only as text has none. Examples include:

- Word and PowerPoint files in a chat with code execution off
- Word and PowerPoint files in a project on claude.ai
- Text from Claude connectors

Moving the proposal into a claude.ai project wouldn't help, because Word files there are also on the list. The inventory should show such a file's label as unknown, because the original may still have one.